Mods in Claude Code received three additions in version 2.1.292. `prompt.autocomplete` is an event a mod hooks to add its own rows to the prompt box's autocomplete list. `$.model.complete` gained prompt caching: `prompt` and `system` take blocks of text, and `cache: true` on a block caches the request up to it. The `agent.spawn` hook now covers workflow agents, with their run and index, so a mod can refuse them.